The competitive-brief skill in Anthropic's product-management plugin includes a Strengths and Weaknesses part written for each competitor. Strengths cover where the competitor genuinely excels and what customers praise. Weaknesses cover where it falls short and what customers complain about. The skill attaches a rule for Claude here: "Be honest and evidence-based — do not dismiss competitors or inflate their weaknesses."